# How to tell the email agent about actions in its system prompt

In the Actions Specification (v2) of the Claude Agent SDK email-agent demo, the agent can offer actions, which are buttons in chat that run a specific operation on one click. To enable this, add a part titled "Action Capabilities" to the agent's system prompt, built from three pieces.

**First, list the templates.** A template is a user-specific pattern with a handler and a parameter schema. The prompt has a heading, "Available Action Templates:", under which the list is loaded dynamically in place of the placeholder `{INSERT LIST OF TEMPLATES HERE - dynamically loaded}`.

**Second, show the format.** The agent emits a JSON object whose `actions` array holds the actions, so include this sample:

```json
{
  "actions": [
    {
      "templateId": "send_payment_reminder_acme",
      "label": "Send payment reminder to ACME Corp for Invoice #2024-001",
      "params": {
        "invoiceNumber": "INV-2024-001",
        "amount": "$5,000",
        "dueDate": "December 15, 2024",
        "daysPastDue": 15
      },
      "style": "primary"
    }
  ]
}
```

**Third, state the guidelines.** Ask for actions that are extremely specific to the user's actual workflow, and give the contrast: "Send payment reminder to ACME Corp for Invoice #2024-001 (15 days overdue, $5,000)" is good, and "Send email" is bad. The same holds for templates, which are tailored to the user's workflows, vendors, teams and processes, as in `send_payment_reminder_acme` and not `send_email`. Tell the agent to match the template to the specific operation needed, to provide every parameter that the template's schema requires, and to include a description with full details of what the action does. One more guideline has it choose an appropriate style among `primary`, `secondary` and `danger`.